Someone working under zero data retention who wants to size a prompt before sending it to Claude has one condition to check: whether the model in the request is among the Covered Models. Restrictions apply to those models. With that caveat, the sizing call on Claude Platform, `/v1/messages/count_tokens`, is eligible for zero data retention. The feature it provides is token counting, which reports an estimated number of input tokens for a message.